**Zod in MCP TypeScript SDK v1 and v2**

Zod is the schema library used for tool input schemas in the Model Context Protocol (MCP) TypeScript SDK, and its use changed between versions. SDK v1 pairs with `zod ^3`, imports it as `import { z } from "zod"`, and uses a raw shape, meaning a plain object of fields such as `inputSchema: { q: z.string() }`. SDK v2 pairs with `zod ^4.2.0`, imports it as `import * as z from "zod/v4"`, and wraps the fields: `inputSchema: z.object({ q: z.string() })`. Anthropic's mcp-builder skill lists these differences in its SDK v2 guide.